Rehearsal dates for an amateur choir live on a whiteboard photo in Daniel's phone. He is building an agent in the freeform breakout of Anthropic's Agent SDK workshop and wants it to work with those rehearsals: when they happen, who attends, and what to bring.

The `schedule` tool category is the match. It reads a file named `calendar.json` from `02-breakouts/freeform/data`. The file holds a JSON array in which each event has a `date` written as `YYYY-MM-DD`, a `time` written as `HH:MM`, a `title`, an `attendees` array of strings, and `notes`.

```json
[{"date": "YYYY-MM-DD", "time": "HH:MM", "title": "...", "attendees": ["..."], "notes": "..."}]
```

Daniel writes one object per rehearsal. An evening session gets a `time` of `19:30`, the singers' names go into `attendees`, and "bring the new sheet music" goes into `notes`.